**Q: Once `/employment-legal:investigation-add` finishes with my new batch, I assume it just files things away silently and I have to go dig through the log myself?**

It is not designed to finish silently. The `investigation-add` skill in the Employment Counsel plugin (anthropics/claude-for-legal, from Anthropic) tells Claude to show two things after processing: the surface ratio and the list of surfaced items, meaning the significant items picked out of the data you added.

There is also a conditional follow-up. If the new data covers an item on the sources checklist, Claude is told to prompt you to update that checklist. The prompt depends on that condition, so it applies only when a checklist item is covered. The rules for the surface ratio and for sources-checklist tracking are kept in the `internal-investigation` reference skill.